**Why Zoom's SDK documentation is silent on the message loop**

The Windows message loop guide in the Zoom plugin (anthropics/knowledge-work-plugins) offers four reasons why the Zoom SDK documentation doesn't mention that apps must process Windows messages to receive callbacks. First, Windows developers are expected to know about message pumps. Second, the sample code uses one, but in patterns that might not be obvious. Third, the SDK works fine when an app already has a message loop. Fourth, the issue is platform-specific and affects only the Windows SDK.